**What decides an MCP server's namespace in the registry**

The prefix at the front of a server name in `server.json` cannot be chosen freely when publishing to the official Model Context Protocol (MCP) Registry. It follows from how the publisher proved their identity: either through GitHub or through control of a domain. No publishing happens until that proof is given, so choosing an authentication method comes first and the name has to match it. Because the registry has not reached general availability and remains in preview, publishers should be ready for possible breaking changes and data resets.